**Keeping a noun's implementation in step with its callers**

A Claude Code mod (a plugin driven by a hooks module) that adds a noun to the `$` object has to implement the same shape that callers read. Two practices hold the two together. First, the mod's hooks take the noun's types from the mod's own types folder, as the `telemetry` mod does:

```ts
import type { Telemetry } from '../types'
```

Second, whatever the mod's `engine.create` hook returns is checked against the noun's entry on `EngineInterface`, which rules out drift. For the `telemetry` mod that entry is `EngineInterface['telemetry']`.